**The `usage` object of a `ResultMessage`**

`usage` is an object on `ResultMessage`, the Claude Agent SDK's end-of-run summary, and it reports token counts and related details. In the output of the Claude Cookbook notebook "Hosting your agent" (May 22, 2026, Python SDK) it included `input_tokens`, `output_tokens`, `cache_creation_input_tokens`, `cache_read_input_tokens`, `server_tool_use`, `service_tier`, `cache_creation`, `inference_geo`, `iterations` and `speed`. Two of those are nested objects:

```
"server_tool_use": {"web_search_requests": 0, "web_fetch_requests": 0}
"cache_creation": {"ephemeral_1h_input_tokens": 0, "ephemeral_5m_input_tokens": 0}
```